**Q: What exactly should I type into Claude Cowork to get a negotiation brief for a vendor renewal?**

Claude Academy provides this prompt to copy into Claude Cowork:

```
Compare the current agreement to the renewal proposal and summarize every material change as a redline table (clause, current, proposed, our position). Then write the negotiation brief: our leverage, their likely pushback, three asks ranked by value, and the walk-away line. Keep it to one page I can take into the call.
```

Run it with a working folder that contains the current agreement, the renewal proposal, your usage export and the comparable quotes. Cowork writes the table and brief back to that folder. The prompt works whether or not the Operations plugin is available to you.